**A zip of seating charts arrives, but the subfolder does not**

An event planner's app asks Claude for seating charts for a wedding. The app receives `summary.csv`, yet the per-table images that the script saved in a `tables/` subfolder never show up.

The cause is how Claude's code execution tool hands files back. That tool runs commands in a sandboxed container, and every `bash_code_execution` call starts with its own fresh, empty directory, reachable as `$OUTPUT_DIR`. Once the command finishes, the API collects only the files sitting directly in that directory and reports them as `file_id` entries in the result's `content` list. Files in a nested folder, in `/tmp`, or in any other location remain in the container and are not returned.

The fix is to have the images placed at the top level:

```bash
cp /tmp/tables/*.png "$OUTPUT_DIR/" && ls "$OUTPUT_DIR"
```

Each returned `file_id` can then be downloaded with the Files API.